Tomás works as a designer at a large retailer where an administrator decides which add-ons staff can use. He wants Claude to pull his scattered checkout notes into one spec, but the Design plugin isn't available to him yet, and he assumes he has to wait.

He doesn't. The Design plugin for Claude Cowork ships with /design-handoff and other research and structuring skills, but it is optional for assembling a design spec. When an admin manages plugins and this one isn't available, Tomás skips that step. He puts his files in one folder, points Claude at it, and uses the prompt, which works without the plugin:

```
Assemble everything in this folder into a single design spec. Structure it as problem, goals, constraints, proposed solution, open questions, and out of scope. Quote the source for any decision already made and flag anything contradictory.
```